A product manager spends the start of each workday catching up on Slack. The task never changes, only the messages do, and she wants a summary prepared without typing the request daily.

The Claude Code team calls this a time-based loop, run in Claude Code with `/loop` or `/schedule`. A specified time interval triggers it. It stops when she cancels it or when the work completes, for example when a PR merges or a queue is empty.

The team recommends it for recurring work and for interfacing with external environments or systems, since a simple way to deal with an external system is to check it on an interval and react to what changed. To manage usage, she can set longer intervals, or have the loop react based on events rather than time.